**Q: I'm listing Slack channels with Anthropic's Terraform provider. Where do I find the IDs that Slack itself uses for each channel?**

A: Look in the read-only `slack` block on each item returned by the `anthropic_beta_claude_tag_slack_channels` data source. It holds two strings. `channel_id` is Slack's identifier for the channel and starts with `C` or `G`, such as `C0456EFGH`. `workspace_id` is Slack's identifier for the workspace the channel is in and starts with `T`, such as `T0123ABCD`. Both differ from the item's own `id`, which starts with `slch_`. The provider is in public beta.

```hcl
data "anthropic_beta_claude_tag_slack_channels" "example" {
  slack_workspace_id = "T0123ABCD"
}

output "slack_channel_ids" {
  value = data.anthropic_beta_claude_tag_slack_channels.example.items[*].slack.channel_id
}
```